**As counsel, I want to confirm something before rollout: nda-review holds no views of its own on NDA terms, and the borderline calls stay with people. Correct?**

Correct on both counts. The nda-review skill in the commercial-legal plugin of Anthropic's claude-for-legal repository states no position on any NDA term. Positions live in the team's configuration file, `~/.claude/plugins/config/claude-for-legal/commercial-legal/CLAUDE.md`, and Claude is told to apply them from there. The skill also doesn't make the call on YELLOW items. YELLOW is the middle category of its GREEN/YELLOW/RED triage, used for an NDA that needs a lawyer's eyes on one or two specific things. The skill surfaces those items for a human, who decides.